To follow how an individual Claude Enterprise member divides their time with unified Claude (chat and Claude Cowork combined) and how that changes, an admin needs activity separated into chat and sessions. The sessions category counts two things: cloud sessions, in which agentic work such as running code or working with files takes place, and use of the Cowork desktop app. This per-member split comes from the Analytics API, which nobody but the Primary Owner can enable or create a key for.